**I'm new to Zoom development. Our support staff handle lots of escalated cases, and we want a Mac video app that sits alongside our ticketing tool. Does the Zoom plugin for Claude describe anything like that?**

It does, under the name "Support command center." This is the third of five macOS Video SDK scenarios in the Zoom plugin, a partner-built Claude plugin found in the anthropics/knowledge-work-plugins GitHub repository. The scenario describes an agent desktop app built for high-volume escalation sessions. It also covers the link to your ticketing tool: the app integrates with internal case/ticket panels. The plugin gives the scenario at a high level, in those two points about the app and its integration.